Checking one event against the Access Transparency transparency log (beta, Compliance API) passes through two stages that rely on two standards. A verifier rebuilds the event's leaf, its entry in the log, and tests an inclusion proof for that leaf against the signed root hash. The Merkle tree and the proof algorithms in the testing stage are taken from RFC 9162. The canonical JSON needed for the leaf comes from elsewhere: the JSON Canonicalization Scheme, RFC 8785.